# Code review: a shell script that exports federation issuers

A teammate submitted this Bash command, intended to export every federation issuer in the organization, archived ones included, from the Claude API's List Federation Issuers endpoint.

```bash
# ANTHROPIC_API_KEY holds our Admin API key
curl "https://api.anthropic.com/v1/organizations/federation_issuers?limit=500" \
    -H 'anthropic-version: 2026-10-21' \
    -H "Authorization: Bearer $ANTHROPIC_API_KEY" > issuers.json
```

**Comment 1, on the credential.** The headers match the reference curl call, and `anthropic-version` is an optional header that is fine to keep. The comment on the first line is the problem. The bearer token for this endpoint must be an OAuth access token with the `org:admin` scope, and an Admin API key is not accepted.

**Comment 2, on `limit`.** The value 500 is out of range. This parameter sets results per page, with 1 as the minimum, 100 as the maximum and 20 as the default.

**Comment 3, on archived issuers.** The export is meant to cover them, yet they are excluded by default. Add `include_archived=true`.

**Comment 4, on pagination.** A single call may not return everything. Each response carries `next_page`, an opaque cursor that goes into the `page` query parameter of the following request. The script should loop until `next_page` is null.

The revised first request, with `$OAUTH_TOKEN` holding the `org:admin` token:

```bash
curl "https://api.anthropic.com/v1/organizations/federation_issuers?limit=100&include_archived=true" \
    -H 'anthropic-version: 2026-10-21' \
    -H "Authorization: Bearer $OAUTH_TOKEN"
```

Later requests in the loop add `page` with the cursor from the prior response.